**New to thinking on Claude: does Haiku 5.5 have it, and is there a catch?** *I'd like to store full responses and replay them later, maybe from a friend's account.*

Claude Haiku 5.5 supports adaptive thinking, where the model decides how much to think and you steer the depth with the effort parameter.

The catch affects your replay plan. Thinking blocks, the parts of a response that carry the model's thinking, are tied to an account on Claude Haiku 5.5. They work in the account that produced them, or in an account linked to that one, and nowhere else. Replaying from your own account meets that condition. Your friend's account does only if it is linked to yours.